**If I add more systems to the month-end-prep skill, say NetSuite plus Ramp, does the whole close process change?**

No. The month-end-prep skill, part of Anthropic's small-business plugin in the GitHub repository anthropics/knowledge-work-plugins, runs the same close sequence and produces the same close packet whichever sources are connected. Adding a source only means more gets reconciled. The mapping for these additional sources is in the skill's `reference/v2_sources.md` file, which Claude reads for systems such as Shopify, NetSuite, Xero, MYOB, Zoho Books, Ramp, Expensify, Gusto and QuickBooks Payroll. The close packet is the Excel workbook and one-page PDF summary that the skill exports at the end of the close. An owner who connects NetSuite and Ramp goes through the same checklist as one who connects only QuickBooks and PayPal.